The `/v1/compliance/activities` endpoint serves the Compliance API Activity Feed, and it is where Access Transparency events are read. Access Transparency records human access to an organization's data by Anthropic personnel. When it is enabled, each such access appears in the feed as an activity whose type is `anthropic_access`. Adding the query parameter `activity_types[]=anthropic_access` to a GET request restricts the response to that type:

```
GET https://api.anthropic.com/v1/compliance/activities?activity_types[]=anthropic_access
```